Developers who need live transcription and closed captions with multi-language translation, chat with rich text, threading and file transfer, or breakout rooms with their 5 roles can find example code for the Zoom Windows Meeting SDK. The chat example both sends and receives messages, while the breakout example creates, manages and joins rooms. The files are `captions-transcription.md`, `chat.md` and `breakout-rooms.md` in the `examples/` folder of zoom-meeting-sdk-windows, a skill in the partner-built Zoom plugin hosted at anthropics/knowledge-work-plugins.